To seed a new analytics warehouse, a developer at a sports-equipment brand reuses the daily "what changed" job and sets its start date six months back, hoping to load the history in one run. The first request fails.

That job polls the Compliance API's cloud session list, `GET /v1/compliance/apps/sessions/remote`, with `order_by=updated_at`. In this order, the `updated_at.gte` or `updated_at.gt` bound on the first page must be within the last 30 days. An older bound returns a 400 `invalid_request_error`:

```text
With order_by=updated_at, updated_at.gte or updated_at.gt must be within the last 30 days. To read older sessions, use order_by=created_at.
```

The historical load belongs in the default order, which takes no `updated_at` filters:

```text
GET /v1/compliance/apps/sessions/remote?order_by=created_at
```

After the backfill, the daily job can continue with `order_by=updated_at` and a recent lower bound.